**A curl command for deleting an RBAC group**

*Can someone show me a working curl line for this? I'm mostly unsure which header the key goes in.*

For the Claude API's Delete RBAC Group endpoint, you can send the API key as a Bearer token in the `Authorization` header:

```bash
curl https://api.anthropic.com/v1/organizations/rbac_groups/$RBAC_GROUP_ID \
    -X DELETE \
    -H 'anthropic-version: 2026-10-21' \
    -H "Authorization: Bearer $ANTHROPIC_API_KEY"
```

Set `RBAC_GROUP_ID` to the ID of the RBAC (role-based access control) Group and `ANTHROPIC_API_KEY` to your key before running it. The `anthropic-version` header is optional on this endpoint. The command works for Claude Enterprise organizations only, and it can't delete a group provisioned by an identity provider (source type `"scim"`) while a directory is connected.